On her first Monday after moving to another department, a data analyst named Lucia opens her terminal and gets an error. She assumes that her sign-in simply timed out over the weekend.

```text
Please run /login · API Error: 401 Invalid authentication credentials
```

This Claude Code error has a different cause than an expired token. The API recognized the format of her credential but rejected the account or organization behind it. Anthropic returns the message when a credential was recently revoked, when an organization was disabled or removed the user's access, or when the account itself was deactivated. Given her move, removed access is a possibility for Lucia to check. The rejected credential can be a saved login or an approved `ANTHROPIC_API_KEY`, so her first step is to run `/status` and see which one is active.